# Worked example: bounding payments engineers in Claude Enterprise

Pluto, an example company, is setting up its Claude Enterprise groups, the named sets of members to which roles (permission sets) attach.

**Starting shape.** Pluto mirrors its organization chart, with one group per business unit plus a cross-unit Engineering group. Mirroring the org chart suits controls that vary by department rather than by risk, and the shape typically exists already in a company's identity provider. Its weak spot is a risk boundary that crosses department lines, which has no group to attach to until someone adds one.

**The problem.** Engineering's role carries broad connector access, and the engineers in Payments & Trust should hold only the permissions they need. Consider a payments engineer who belongs to both Engineering and a narrower group. Claude Enterprise gives her the union of both groups' roles. Engineering grants the broad connector access, so she has it, and the narrower group's role cannot subtract it.

**The fix.** Pluto adds a dedicated `payments-eng` group with its own role. Its payments engineers sit in `payments-eng` and stay out of Engineering.

| Payments engineer's membership | Engineering's broad connector access |
|---|---|
| Engineering only | Granted |
| Engineering and `payments-eng` | Granted through the union |
| `payments-eng`, not Engineering | Not inherited |

**The resulting pattern.** Pluto now has the hybrid pattern: department groups carry the everyday controls, and a carved-out group sits where the boundary is. Companies that need a risk boundary typically arrive at this structure. It holds only while the carved-out members remain outside the broad group, because adding a payments engineer back to Engineering restores the access.